Someone who wants to talk about dinner with Claude without Instacart coming up, yet wants to keep the app connected, can disable it for that chat alone. Claude then leaves the app unused in that conversation. The control is a per-app toggle: select the "+" at the chat's lower left, hover over Connectors, and turn the app's toggle off.